**Q: One of my inventory workers might hang halfway through its shard while I'm away from the keyboard. Does the Claude Code Migration Kit say how that gets caught?**

It does, through a progress invariant in the gap inventory prompt. While workers run, the row counts of their shard files must grow between polls. A worker whose shard shows no growth for three minutes is treated as failed. Claude is then to recover that worker's rows from the journal or from disk and report the stall. The prompt puts the responsibility on Claude and not on the human: "Stalls are yours to heal, not mine to notice."